Checking that a cited case remains good law, and verifying precedent, become part of the clearance and infringement-triage skills in Anthropic's claude-for-legal `ip-legal` plugin once a case-law tool is connected. Avoiding hand-assembled reference lists for freedom-to-operate and prior-art work takes a patent research connection, after which those skills fetch references on their own. Sending portfolio exports, C&D (cease-and-desist) templates and enforcement-log updates through a channel of the user's choosing depends on connecting Slack or Google Drive.